Testing one script against a second interpreter takes no installation in a Claude Managed Agents (beta) cloud sandbox, because Python 3.10, 3.12 and 3.13 sit alongside the default, 3.11. For managing packages, the agent can choose among Poetry, uv and pip. A bare `python3` gives 3.11, so reaching a non-default interpreter means calling its version-specific command, such as `python3.12`.

```bash
python3.12 test_script.py
```